Fixing a bug or writing tests is routine work, while refactoring a codebase or building a new feature is a larger job that may be long-running and asynchronous. Anthropic's Claude Code product page says both categories fall within what Claude Code can take on, so the tool is described as suited to short everyday tasks as well as lengthy ones.